The `CLAUDE.md` contributor guide in `anthropics/anthropic-sdk-csharp`, the repository of Anthropic's official C# SDK for the Claude API, sets two baseline rules for testing. A change in behaviour is expected to arrive with a test that fails before the change and passes after it. New internal classes are expected to get unit tests of their own, so end-to-end coverage alone does not satisfy the guide for such a class.